`/mnt/memory` has to let the worker's user create directories inside it when a self-hosted Claude Managed Agents (beta) worker mounts memory stores. Without that permission, the log shows `cannot create the memory store's folder` along with `the worker host must make this mount path writable`. Create the directory and hand it to the worker's account, shown here as the placeholder `WORKER_USER`:

```bash
mkdir /mnt/memory
chown WORKER_USER /mnt/memory
```

macOS hosts are the exception and follow their own host preparation steps.